Copying a token out of the browser and pasting it into a shell has become a morning ritual for the data journalists at a newsroom. They use a self-hosted Claude Managed Agents server for dataset-cleaning agents and want to sign in straight from the command line.

Terminal login covers that. It uses the application whose client ID appears in `login_client_id`, a field of an `auth.issuers` entry (an OpenID Connect issuer whose tokens the server accepts). Only one issuer can set the field, so a newsroom with separate issuers for staff and freelancers has to pick one.

```yaml
auth:
  issuers:
    - name: newsroom
      issuer_url: https://login.example.com
      audiences: [data-desk]
      login_client_id: terminal-app-client-id
      login_scopes: [openid]
      roles:
        - group: data-team
          role: developer
```

`login_scopes` sets the scopes that the login requests. Its default is `[openid]`, shown explicitly above, and the field needs `login_client_id`.